**My MCP proposal was ready, but the agenda was full and it got bumped. A colleague's was sent back for rework. Do we both lose our seniority in the queue?**

Your colleague does and you don't. Each entry in the Model Context Protocol SEP review queue records a readiness date, which release managers use, oldest first, to order proposals after review type and roadmap alignment.

SEP-3398 (accepted 2026-10-14) treats your two cases differently. A ready proposal deferred solely because the agenda ran out of time keeps its readiness date. A proposal returned for substantive revision is given a new readiness date when it is resubmitted. The word "solely" matters, since keeping the date applies when lack of agenda time was the only reason for the deferral.